**`allowManagedPermissionRulesOnly` and the sandbox**

`allowManagedPermissionRulesOnly`, the managed Claude Code setting that limits permission rules from developers' files, has an exception involving the sandbox. When the sandbox is on, a developer's `Edit` and `WebFetch(domain:...)` allow rules in user, project, local or `--settings` files can still widen what shell commands can write to and connect to. Setting the key to `true` therefore does not by itself fix the write and connection limits of sandboxed shell commands.